**Protected health information stays out of Claude Science**

Researchers using the Claude Science desktop app need to keep protected health information out of it. The reason is contractual: the app falls outside Anthropic's Business Associate Agreement, with no coverage under that agreement offered for it. Access to the standalone app ended on December 16, 2026, and Enterprise organizations lost access on January 8, 2027, as Claude Science moved into Claude.